**Google Cloud KMS as the key provider for CMEK**

CMEK stands for customer-managed encryption keys. When Google Cloud KMS holds the key, setup has three stages: the customer creates a Cloud KMS key, gives Anthropic access to that key, and then puts it to use in a Claude product. The products covered are Claude Platform, Claude Enterprise, and Claude Models on Google Cloud (Anthropic managed). Claude Code can set up the feature from this prompt:

```text
/claude-api help me configure a customer-managed encryption key with Google Cloud KMS
```